Auto mode is the mode in which new Claude Code sessions start by default in the terminal and in VS Code. In it, Claude works without routine permission prompts. Actions such as shell commands and network requests are checked by a separate model, called the classifier. A user who prefers to be asked before file changes and most commands can press Shift+Tab until the status bar reads "manual mode on."